Two users of Claude Desktop on third-party (3P) 20.12914.0 or later may find that their model didn't change after the administrator set a new default. One had selected an Opus model, and the default moved from one Sonnet model to a newer Sonnet model. The other had selected an `eu.anthropic.` ID, and the new default carries a `global.anthropic.` ID. Both outcomes are expected. Reordering `inferenceModels` so that a new model is first leaves alone picks from another family (Opus or Haiku in this case) when the default stays within its family, and picks in another region or gateway route.